**`model_breakdown` in the Claude Code Usage Report**

`model_breakdown` is an array in each record of the Claude Code Usage Report (Claude API, beta endpoint `GET /v1/organizations/usage_report/claude_code`) that splits token usage and cost by AI model. Every entry names the `model`, carries a `tokens` object with `input`, `output`, `cache_creation` and `cache_read` counts, and includes an `estimated_cost` object.

```json
{
  "estimated_cost": {"amount": 186, "currency": "USD"},
  "model": "claude-opus-5-5",
  "tokens": {
    "cache_creation": 2340,
    "cache_read": 8790,
    "input": 45230,
    "output": 12450
  }
}
```